**For the anthropic-sdk-python test suite, I'm assuming `./scripts/test` is all I need. Anything else to start first?**

Yes, that script alone isn't enough for most of the suite. In anthropics/anthropic-sdk-python, most tests require a mock server set up against the OpenAPI spec. The contributing guide links to steady (github.com/dgellow/steady) for this. The repository provides one script to start the mock server and another to run the tests:

```sh
$ ./scripts/mock
```

```sh
$ ./scripts/test
```

Start the mock server with the first command, then run the tests with the second.